**After posting a heartbeat for a work item in my self-hosted sandbox environment, how can I tell whether the lease was really renewed?**

Look at `lease_extended` in the response body. The Claude API's beta Record Heartbeat endpoint (`POST /v1/environments/{environment_id}/work/{work_id}/heartbeat`) returns a `BetaSelfHostedWorkHeartbeatResponse`, and its `lease_extended` boolean reports whether this heartbeat managed to extend the lease on the work item. A value of `true` means the extension succeeded, and `false` means it did not. The same response includes `ttl_seconds`, the effective TTL on the lease. If you run the pre-built environment worker from the SDKs or CLI, it sends these heartbeats for you.